**How many objectives and endpoints go in the synopsis with the clinical-trial-protocol skill?**

Anthropic's clinical-trial-protocol skill, in the anthropics/healthcare repository, sets counts for both bulleted lists in the Synopsis table of Section 1.1.

For objectives, Claude lists 1 primary objective, 2-4 secondary objectives and, if applicable, 1-3 exploratory objectives. For endpoints, it lists 1 primary endpoint with its measurement timing, 2-5 secondary endpoints with timing, and exploratory endpoints if applicable, with no count given for those.

Each list also carries the same consistency rule. The skill's instruction under both Objectives and Endpoints reads "Must match Section 4 exactly", so the Synopsis versions may not differ from what that part of the protocol says.